**Files that skill scanning can't open (Claude Desktop 20.3155.0 or later)**

Skill scanning in Claude Desktop on third-party (3P) can't open compiled programs, Word, Excel, or PowerPoint files, databases, or archives such as `.tar.gz`. In Claude Desktop 20.3155.0 or later, the app still saves a skill that contains them, and from 20.10192.0 it also saves an uploaded plugin that does. The model running the scan sees at most the names of these files. Nobody has checked what is inside them, and Claude can run a program among them in a session.